# How to follow one pull request through the `pr_review_crew` notebook

"Unblocking code review with the Claude Agent SDK" is a standalone recipe in the anthropics/claude-cookbooks repository on GitHub. Its notebook, `claude_agent_sdk/pr_review_crew/pr_review_crew.ipynb`, puts a team of agents on a pull request and tracks a single pull request through three steps.

**Set up the project.** These commands prepare the uv environment, which provides one kernel that every notebook in the directory runs on:

```
git clone https://github.com/anthropics/claude-cookbooks.git
cd claude-cookbooks/claude_agent_sdk
uv sync
uv run python -m ipykernel install --user --name="cc-sdk-tutorial" --display-name "Python (cc-sdk-tutorial)"
```

Add a Claude API key to your `.env` file as `ANTHROPIC_API_KEY=`.

**Step 1: find.** A single bug hunting agent looks for bugs. It is given two copies of the code, the version in the pull request and the version from before it, and it runs the same input on each.

**Step 2: prove.** A fresh agent, working in a new session, writes a failing test for each bug. The agent does not rule on its own work. The recipe's code runs every test twice on both versions, and a rule written in code decides whether the bug is proven.

**Step 3: patch.** A patcher agent fixes each bug that was proven in step 2.

As you read the notebook, keep track of who acts and who decides. Agents find the bugs, write the tests and write the patches. Code, not an agent, decides every proof and every fix.